Frustrated by a domain that wouldn't leave "Pending," a game studio's Claude Enterprise Owner deleted it from the settings and added it back, hoping for a reset. The DNS record is visible in the right place, yet the status hasn't moved.

In domain verification for Claude single sign-on (SSO), each re-add generates a new verification value. The TXT record published earlier no longer matches, so she must update DNS with the new value.

A mismatch can also come from copying. The check is case-sensitive and requires the full string, including the `anthropic-domain-verification-…=` prefix, and a single differing character keeps the domain Pending. She pastes the new value exactly, lets it propagate, and clicks "Refresh" to re-check DNS. If the record is correct and propagated but the status still shows Pending, the next step is to contact Support.